**Claude Code's starting directory sets its file access**

The directory where you launch Claude Code determines which files it can work with. Started from a monorepo subdirectory such as `packages/api/`, Claude Code can read and write files inside that directory. A change that crosses package boundaries needs more: to update a shared type that both the `api` and `web` packages import, you have to grant Claude access to the sibling directory. The `additionalDirectories` setting and the `--add-dir` launch flag each provide that grant.